**Design note: from streaming demo to production voice assistant with Claude and ElevenLabs**

*Scope.* A real-time Python assistant that listens, transcribes with ElevenLabs speech-to-text, answers with Claude's streaming API, and speaks with ElevenLabs text-to-speech (TTS). The design follows the Claude Cookbook notebook "Low latency voice assistant with ElevenLabs".

*Speech output.* Use the ElevenLabs WebSocket API instead of one TTS request per sentence. It preserves context between text chunks, so prosody (rhythm, stress and intonation) stays natural, and it returns audio chunks as soon as they are ready. The notebook describes the result as the lowest possible latency with the best audio quality.

*Work beyond basic streaming.* Four requirements remain:

1. **Continuous playback.** Chunks have to play back to back with no gaps or crackling, which calls for careful buffer management and pre-buffering.
2. **Microphone input.** Recording happens in real time and must handle audio formats and sample rates properly.
3. **Conversation state.** History is kept from turn to turn so that Claude can refer to earlier context.
4. **Audio quality.** Audio is converted between formats (PCM, WAV) without introducing encoding artifacts.

*Reference implementation.* The Cookbook's `stream_voice_assistant_websocket.py` is a complete conversational assistant, presented as production-ready. Its features line up with the design as follows.

| Need | What the script provides |
|---|---|
| Capture speech | Microphone recording with Enter-to-stop control |
| Turn speech into text | ElevenLabs speech-to-text transcription |
| Remember earlier turns | Claude streaming with conversation history |
| Speak promptly | WebSocket-based TTS with minimal latency |
| Avoid gaps | Custom audio queue for gapless playback |
| Keep talking | Continuous conversation loop |